**`aud`: the one claim taken from the receiving server**

`aud` is the only claim in a Claude Managed Agents workload authorization grant whose value comes from your metadata; Anthropic or the customer sets the rest. The grant is a JWT sent to your token endpoint in this beta flow. The claim is an array that contains your authorization server's issuer URL and nothing else, exactly as the URL appears in that metadata:

```json
{
  "aud": ["https://auth.example.com"]
}
```